To see every OpenTelemetry span from the Anthropic TypeScript SDK written out on the console, build a tracer provider whose single span processor hands spans to a console exporter. The pieces nest from the inside out: the exporter goes into the processor as `{ exporter: ... }`, and the processor goes into the provider's `spanProcessors` list. All three come from one package, `@opentelemetry/sdk-trace`, under the names `ConsoleSpanExporter`, `SimpleSpanProcessor` and `TracerProvider`.

```typescript
import { ConsoleSpanExporter, SimpleSpanProcessor, TracerProvider } from "@opentelemetry/sdk-trace";

const exporter = new ConsoleSpanExporter();
const processor = new SimpleSpanProcessor({ exporter });
const provider = new TracerProvider({ spanProcessors: [processor] });
```